**Did this response pause for compaction?**

With `"pause_after_compaction": True` in a `compact_20260112` edit, each Messages API response has to be inspected to see whether threshold compaction (beta) occurred. A test that works for both written and blocked summaries is needed, and the stop reason fails it: a blocked summary reports `"refusal"` where `"compaction"` might be expected. Scanning the content list covers both cases. In the Python SDK, the thing to look for is a block of type `"compaction"`.

```python
# Look for the compaction block, not the stop reason
compaction_block = next(
    (block for block in response.content if block.type == "compaction"), None
)
if compaction_block is not None:
    ...  # the request paused at compaction
```